The `type` field inside the `thinking` parameter of a Claude Messages API request controls whether Claude reasons before it answers. Two values switch that up-front reasoning off: `"disabled"` and `"between_tools"`. The choice depends on the model, because each model accepts one of these values or neither of them. Claude Haiku 5.5 takes `"disabled"`, for example, and Claude Sonnet 5.5 takes `"between_tools"`, each only at `high` effort or lower. Once either value is set, `thinking` carries no other field. In the Python SDK, the argument for Claude Haiku 5.5 looks like this:

```python
thinking={"type": "disabled"}
```